**One stored value, two possible response values**

A lookup table for comparing stored activities with Security posture results in the Compliance API cannot be one-to-one. Two response statuses, `attested_accepted_risk` and `failed_check_accepted_risk`, lead back to the same activity value, `accepted_risk`. The response status `attested_completed` leads to `completed`. No response status leads to `control_failed`, so leave that value unmapped. This `status` pairing applies only while the attestation is in effect.